**One test run was enough: blocking further calls**

After `run_tests` has run as an async call on the Claude Messages API (answered with `status: "running"`, finished later), you may want Claude to leave it alone. Its definition must remain in every later request, so deletion isn't an option. One route is to refuse each new call:

```json
{
  "type": "tool_result",
  "tool_use_id": "toolu_07",
  "content": "run_tests is no longer available.",
  "status": "failed"
}
```

That refusal is the fallback for models that lack mid-conversation tool changes. Where that beta feature is available, withdraw the custom tool with a `tool_removal` block.